`cache_control` is the marker that turns on prompt caching for a system prompt in the Anthropic Ruby SDK. It belongs on the last text block of the `system_:` array, which is the Ruby keyword for the system prompt in `client.messages.create`. The basic value is `{ type: "ephemeral" }`. In this Claude Opus 5.6 request, the only block is also the last one.

```ruby
message = client.messages.create(
  model: :"claude-opus-5-6",
  max_tokens: 16000,
  system_: [
    { type: "text", text: long_system_prompt, cache_control: { type: "ephemeral" } }
  ],
  messages: [{ role: "user", content: "Summarize the key points" }]
)
```